Knowing how the usage fields look while a Claude app's cache loop is healthy pays off on the day the numbers change. A developer with that picture can see that cache reads have dropped, for example when `cache_read_input_tokens` in Claude API responses comes back at zero. The drop is a symptom with a definite cause, and the next job is to track down that cause, the specific invalidator that broke the prompt cache.